**Q: I set up cheap, narrowly tooled workers in Claude Managed Agents. Listing them on the coordinator is enough to make it stick to them, right?**

Listing alone doesn't restrict it. By default the coordinator may also define its own inline agents, which use its model and all its tools. Disable `subagents.inline_agents` to keep it to your list. If dynamic workflows (runs for work with many pieces) are on, disable `workflows.inline_agents` too and name the workers in `workflows.predefined_agents`. In Python, with `reviewer` as the worker:

```python
multiagent={
    "type": "multiagent_20261001",
    "subagents": {"type": "enabled", "predefined_agents": [reviewer.id],
                  "inline_agents": {"type": "disabled"}},
    "workflows": {"type": "enabled", "predefined_agents": [reviewer.id],
                  "inline_agents": {"type": "disabled"}},
},
```

This type is beta, and Amazon Bedrock accepts only `coordinator`.